# Console or MDM: choosing where to define BigQuery for Claude Desktop

On a third-party inference deployment, Google's BigQuery MCP server can be given to Claude Desktop in two ways. Pick the one that matches how your organization already manages Claude Desktop configuration.

## If you use the Enterprise Admin Console

Go to claude.ai → **Organization settings**, and open **Connectors** under **Desktop 3P**. In **Managed MCP servers**, click **Add → Blank**, complete the form, and click **Save changes**.

| Field | Value |
| - | - |
| **Name** | `BigQuery` |
| **Transport** | **Streamable HTTP** |
| **URL** | `https://bigquery.googleapis.com/mcp` |
| **OAuth** | **Bring your own client** |
| **Client ID** | From your Google Desktop-app OAuth client |
| **Client secret** | From the same client |
| **Authorization server** | `["https://accounts.google.com"]` |

## If you use MDM or a bootstrap server

Supply the same information as a `managedMcpServers` entry, replacing the placeholders with your client's values:

```json
{
  "name": "BigQuery",
  "transport": "http",
  "url": "https://bigquery.googleapis.com/mcp",
  "oauth": {
    "clientId": "CLIENT_ID.apps.googleusercontent.com",
    "clientSecret": "GOCSPX-YOUR_CLIENT_SECRET",
    "authorizationServer": ["https://accounts.google.com"]
  }
}
```

## Users still connect individually

Defining the server doesn't sign anyone in. Every user goes to **Plugins** in Claude Desktop, clicks **Add** beside **BigQuery** in the **From your organization** list, and accepts Google's consent screen in a browser. Because the app asks Google for offline access automatically, later token refreshes happen in the background with no new sign-in.